**An existing discount and a new price list**

Priyanka administers the Claude workspace for a soil microbiology lab that joined the discounted Team plan in spring 2026. She has seen cheaper rates advertised for researchers and expects to have to reapply.

She has nothing to do. Workspaces already on the discounted Team plan before August 27, 2026 move automatically to the new Claude Team plan for scientists pricing for billing charges after August 27, 2026. Seats added after that date are billed at the new pricing too, and the workspace admin gets an email with the details.

The automatic move doesn't cover a lab applying the discount to a standard Team plan for the first time. That lab must complete the application flow to verify eligibility, then apply the discounted pricing in Settings > Account under Program verifications.